`contact:read:list_contacts` is the granular OAuth scope for Search company contacts, an endpoint in the Contacts group of Zoom Team Chat, and it is also listed as `contact:read:list_contacts:admin`. It starts with `contact`, while the group's other two scopes start with `team_chat`: `team_chat:read:contact` gets a user's contact details and `team_chat:read:list_contacts` lists a user's contacts. The three endpoints appear in `granular-scopes.md`, the OAuth scope reference in the Zoom plugin of Anthropic's `knowledge-work-plugins` repository.